Hana coordinates events and has forty speaker registrations to enter into a web form. She likes the idea of handing the typing to an assistant, but she is wary of anything that works out of sight, and the site sometimes shows an "are you human?" puzzle.

Claude Code's Chrome integration, which drives the browser through the Claude in Chrome extension, suits both concerns. Browser actions run in a visible Chrome window in real time, so Hana can watch each field being filled. When Claude encounters a login page or a CAPTCHA, it pauses and asks her to handle it manually, so she should expect to step in at those moments. To begin, she signs in to Claude Code with `/login` on a direct Anthropic plan (Pro, Max, Ultra, Team, or Enterprise) and runs `claude --chrome`.